A runbook at an energy-metering company covers the renewal of its agents' proxy certificate and ends at the line where the new secrets are applied to the cluster. A reviewer asks whether anything is missing.

The restart is missing. The company runs self-hosted Claude Managed Agents on Kubernetes with the egress gateway, the proxy between sandboxes and the internet. After the gateway's certificate authority and gateway key are created again, both the servers and the gateway must be restarted:

```bash
kubectl -n cma-server rollout restart deployment -l anthropic.com/role=server
kubectl -n cma rollout restart deployment/cma-egress
```

The first command restarts the servers, selected by the label `anthropic.com/role=server` in the `cma-server` namespace. The second restarts the gateway, whose deployment is `cma-egress` in the `cma` namespace. The runbook should also state that the renewal is done while no session runs.